**My monitoring waits for the real stop reason to show up after I clear a `requires_action`. For one stopped thread it never came. Is that a bug? (Claude Managed Agents beta, async tools.)**

Only the budget gives you that follow-up. When a call waits on you after a stop, the idle event has `requires_action` in place of the stop's reason.

At the budget, your answer lets the script continue, or the server ends it. Once no script is open, `budget_reached` follows.

For every other stop, no later idle event has the stop's own reason, so monitoring shouldn't wait for one. A subagent's thread doesn't terminate in that case, and the agent can continue after your answer or message.